A catering company's quote assistant calls a `build_quote` tool whose input holds a nested menu: courses, and dishes within each course. The developer has been explaining the expected layout in three paragraphs of prompt text and would rather show a finished call.

The Claude API has a field for that. An `input_examples` array in the tool's definition holds sample inputs, and they show Claude how to structure nested inputs, which formats to use and when an optional parameter belongs in a call.

```json
"input_examples": [
  {"guests": 40, "menu": {"starter": ["soup"], "main": ["risotto"]}},
  {"guests": 12, "menu": {"main": ["salmon"]}, "service": "buffet"}
]
```

Examples add to prompt tokens. One with nested objects costs about 200 tokens and one with a few flat values about 100, so these two come to roughly 400. The developer should validate both against the tool's `input_schema`, because the API does not always reject an invalid example.